# Troubleshooting: Claude returns an empty response with `end_turn`

**Symptom.** A Claude Messages API call succeeds with `stop_reason: "end_turn"`, but the response is exactly 2–3 tokens long and has no content. It tends to happen after tool results, when Claude determines that the assistant turn is already complete. The Python SDK example below uses `claude-opus-5-6`.

**Check 1: text after a tool result.** A `tool_result` block returns a tool's output to Claude. If a text block follows it directly, the history shows user text after every tool result, and Claude ends its turn to keep to that pattern. Remove the text so that the user message holds the result alone:

```python
{
    "role": "user",
    "content": [
        {"type": "tool_result", "tool_use_id": "toolu_123", "content": "6912"}
    ],
}
```

**Check 2: a finished response sent back unchanged.** Returning Claude's completed response with nothing added is the other common cause. Claude has already concluded that it's done and stays done, so an unmodified retry achieves nothing.

**Check 3: an async tool call still in progress.** With async tools, an application can answer a tool call with `status: "running"`, and Claude can end its turn before that call finishes. Don't send a continuation prompt while such a call is running. Deliver the call's result when it's ready.

**Last resort.** If the message structure is correct, no async call is running, and empty responses persist, add a continuation prompt as a new user message:

```python
response = client.messages.create(
    model="claude-opus-5-6", max_tokens=1024, messages=messages
)

if response.stop_reason == "end_turn" and not response.content:
    messages.append({"role": "user", "content": "Please continue"})
    response = client.messages.create(
        model="claude-opus-5-6", max_tokens=1024, messages=messages
    )
```